Reviewing a colleague's setup notes, a systems administrator notices that the sign-in return address points to the colleague's own machine rather than to a public server. He suspects a placeholder was left in by mistake.

It is not a mistake. The Asana plugin for Claude Code uses the redirect URL `http://localhost:8080/callback`, which is Claude Code's local OAuth callback. It is `localhost` by design: Claude Code runs on the user's machine and catches the authorization code on a local listener.

What the administrator should check is the port. The `8080` in the redirect URL registered in the Asana OAuth app must match the `--callback-port` value used when the server is added:

```bash
claude mcp add --transport http \
  --client-id YOUR_CLIENT_ID --client-secret \
  --callback-port 8080 \
  asana https://mcp.asana.com/v2/mcp
```